Twenty-two tools, each with a name that starts with "get-", make up the published tool list of one market data plugin in the Claude marketplace. Thirteen begin with "get-websites-", three with "get-website-", and two each with "get-pages-", "get-segments-" and "get-app-". Together they span websites, pages, segments and apps, and the plugin that lists them is Similarweb.